**Isn't trying the link flow on the production app forbidden?**

*Everywhere I've worked, you register a sandbox app for OAuth testing. I'd also expect to version the production app yearly. Same with Claude's Linked billing?*

A second app is optional. With Linked billing (beta), where customers pay for your product's Claude usage through their own Claude organization, a new app starts in testing, so you can try linking with your production app and its test users. If you do register a separate test app, it has its own connections, test users, status, and operator service account.

Drop the yearly replacement idea. A customer's connection works only with the app that they linked, so keep Linked billing on one production app for as long as you offer it.